Kwame's prompt for sorting maintenance requests has grown into one long paragraph. Sample requests blur into the instructions, and the reasoning in the reply runs straight into the verdict.

XML tags combined with other prompt engineering techniques fit this. The Claude documentation used in the Claude Cookbook guide "Retrieval augmented generation" (July 2, 2024) said the combination creates "super-structured, high-performance prompts". It named two pairings: multishot prompting, where examples go inside `<examples>` tags, and chain of thought, where step-by-step reasoning goes in `<thinking>` tags and the result in `<answer>` tags.

```
<examples>
"Boiler leaking in unit 4" -> urgent
"Hallway needs repainting" -> routine
</examples>

Before answering, explain your reasoning step-by-step in <thinking> tags.
Then give the category in <answer> tags.
```

With this layout Kwame's samples sit apart from his instructions. The advice dates from the Claude documentation of July 2024.